`/comps`, a slash command in Anthropic's anthropics/financial-services repository, ends its workflow by delivering two items. The first is the comparable company analysis itself as an Excel (.xlsx) file. The second is a summary that highlights three things: the rationale for selecting the peer group, key insights such as which companies trade at a premium or a discount, and median multiples for reference.